**Capping the effort level for Claude Code users**

An administrator who wants users to stay at or under a certain effort level needs the `maxEffortLevel` setting. Putting `effortLevel` in managed settings does not achieve this. Claude Code resolves effort by taking the first source that applies, and settings come after in-session picks and the launch flag, so anyone can run `/effort xhigh` or start with `claude --effort xhigh` to move past a managed `effortLevel`.